Debate coaches want a research helper on their league's website this season, but the students already spend their time in Discord. The developer fears building the whole thing twice.

The research analyst quickstart for Claude Managed Agents (beta) addresses both stages. It is in the `anthropics/claude-quickstarts` repository under `managed-agents/chat-sdk` and runs as a browser chat built with Vercel's Chat SDK. Every conversation is backed by one persistent session, the running agent instance that holds the transcript, runs tools in a sandbox and streams events. A student's follow-up question goes to the same session as the first one.

The move to Discord is an adapter change. Swapping the Chat SDK adapter carries the same handler to Slack, Teams, Discord or WhatsApp, so the developer launches in the browser and reuses the handler afterward.